A 400 `invalid_request_error` at request time is how the Claude API answers a badly formatted domain in a web tool's filter list. One cause is an asterisk inside the domain name, as in `ex*.com` or `*.example.com`. After the domain, in the path, an asterisk is fine, so `example.com/*/articles` and `example.com/*` both pass. This wildcard rule holds for `allowed_domains` and `blocked_domains` alike.